When Claude Platform's web fetch tool retrieves a PDF, the file arrives base64-encoded in the `data` field of the document's `source`, alongside `"type": "base64"` and `"media_type": "application/pdf"`. That `document` block sits in a `content` field. Next to it are `url`, the address that was fetched, and `retrieved_at`, a timestamp like `"2025-08-25T10:30:02Z"` recording when the content was retrieved. The object wrapping these three fields has the type `web_fetch_result`.